**Q: Our QA contractor has the test link for our connector, but Claude won't let her sign in. Shouldn't the link be enough?**

Not if access to your OAuth app is restricted to testers. Open the app's **Settings** tab in the Claude Console and look at **Who can link**, the setting that controls who can sign in to your product with Claude (a beta feature). When it reads **Test users only**, add her email address to the app's **Test users** list, using the address of the Claude account that she tests with. If your login page shows the Claude sign-in button only to test users, for example by checking a cookie, also make sure that it recognizes her browser as a tester's.